The cost sheet for a catering company's menu-quoting agent has one price column, for Claude Sonnet 5. The agent occasionally gets a plan from a stronger model inside the same request, and the developer assumed that part was charged at the same rate.

A second column is needed. In the advisor tool (Messages API, beta, header `advisor-tool-2026-03-01`), the tool definition has a required `model` string holding the advisor's model ID, and advisor calls are billed at that model's rates. The request's own model is the executor, which generates the bulk of the tokens at executor rates.

```json
{
  "type": "advisor_20260301",
  "name": "advisor",
  "model": "claude-opus-5-6"
}
```

Here the consultations are priced as `claude-opus-5-6` usage, while the quotes themselves are written by `claude-sonnet-5`. The `model` field has no default, and not every ID works: the advisor must form a valid pair with the executor.